Moments after the request linking its Claude workspace to a new Amazon S3 bucket succeeded, a moving company's developer reaches for the switch that sends live quote requests through. The workspace never had a bucket for safety data before.

The switch should wait. With customer-owned storage in Enterprise Frontier Safeguards (EFS, in beta), an Admin API attach doesn't take effect right away. In the meantime, Sealed Safety Data from a workspace that had no safety data bucket might go to Anthropic-managed storage.

Send test requests that contain no sensitive data, and watch `slab/` and `safeguards-data/slab/` in the bucket. When the first new object arrives, keep to test requests for 10 more minutes, because Anthropic's servers don't all pick up the change at once. If another workspace already writes to this bucket, new objects prove nothing about this attach, so ask your Anthropic account team first.